**Do I have to write a temp file before uploading to the Claude Files API in Java?**

*My app receives documents as bytes in memory. The examples I've seen all upload from a path, so I assumed I need to save to disk first.*

No temporary file is needed. In the Anthropic Java SDK, the `file(...)` method on `FileUploadParams.builder()` takes three kinds of input: a path such as `Paths.get("/path/to/doc.pdf")`, an `InputStream`, or a `byte[]`. Pass your byte array directly:

```java
// bytes is a byte[] holding the document
FileMetadata meta = client.files().upload(
    FileUploadParams.builder()
        .file(bytes)
        .build());
```

An `InputStream` goes in the same position. Calling `client.files()` without a beta header requires Java SDK 2.56.0 or later.